An agent that only works on local files and runs shell commands has no use for the web, and the recommended tool setup in Claude Managed Agents begins from that state. The prebuilt tools are enabled, the two web tools (`web_fetch` and `web_search`) are disabled, and the toolset's permission policy is `auto`. A web tool is added only for a job that requires it. These choices are all made on the `agent_toolset_20260401` entry, using its `default_config` for the policy and its `configs` list for the web tools.